Anthropic Java SDK 3.3.0 and later releases let the stream of a Claude Managed Agents session be the target of an enhanced `for` loop. The object returned by the beta method `streamStreaming` goes directly after the colon, and each pass yields one session event. Releases before 3.3.0 do not support this form.

```java
try (var stream = client.beta().sessions().events().streamStreaming(session.id())) {
    for (var event : stream) {
        if (event.isSessionError()) System.out.println("\n[Error]");
        else if (event.isSessionStatusTerminated()) break;
    }
}
```